A session in Claude Managed Agents (beta) is a stateful resource. Its transcript persists until you delete it, and this holds for sessions that target a `self_hosted` environment, where a worker process on your infrastructure runs the agent's tool calls. Sessions are not eligible for zero data retention (ZDR). One exception exists, which is self-hosted Managed Agents under Legacy ZDR.